After a rebrand, a dental-supply catalog writer wants tidier names everywhere. The plan is to create a freshly named machine account, swap it in for the one that charges distributors for their Claude usage, and retire the old one.

That plan is risky under Linked billing, the Claude Platform beta in which customers pay through their own Claude organization. The account in question is the OAuth app's operator service account, the only one that can bill linked customers. Once customers are linked, the two actions have different effects:

- **Changing the operator** stops customers' OAuth tokens from billing.
- **Archiving the operator** stops all billing as your app.

After either action, `auth.claude.com` refuses every refresh of a working token with `unauthorized_client`. With distributors already linked, keeping the current operator selected and unarchived avoids the interruption.